A regional sales planner named Tomás is not a marketer by title, but he needs to understand how customers are experiencing his company's brand before a quarterly review. He would rather type a plain question than learn a set of menus, and he wonders whether a tool built for marketing teams is meant for someone in his role.

Adobe CX Enterprise Coworker, a plugin in the Claude marketplace, is described as serving both marketers and business practitioners, so a planner like Tomás is within its intended audience. Its listing names three kinds of work that users can do in natural language: accessing insights, analyzing customer experiences, and completing marketing tasks. That work takes place across Adobe CX Enterprise. For Tomás, this means phrasing his request as ordinary sentences, and it covers analysis as well as getting marketing tasks done.